**Q: I attached a document to my Clinical Trial Forecast run, and it has no PubMed id, no DOI, nothing like that. How is Claude supposed to reference it?**

Claude cites it by its file path. Anthropic's Clinical Trial Forecast skill keeps a run's documents, such as papers, protocols and regulatory documents, under sources/docs/. An attached document with no identifier of its own is cited with the bracketed URL form, holding the path in place of a web address:

```
[URL sources/docs/<name>]
```

The path form is for documents that lack an identifier. The skill's other inline forms are an NCT id, a PMID, a DOI or a web URL.